The AI-Assisted Agent Generation Template in the plugin-dev plugin advises putting both project context and output expectations into the request that asks Claude to generate an agent. It gives one example request for each. The first supplies the technology stack for a review agent:

```
"Create a code review agent. This project uses React and TypeScript, so the agent should check for React best practices and TypeScript type safety."
```

The second defines what a performance agent should return:

```
"Create an agent that analyzes performance. It should provide specific recommendations with file names and line numbers, plus estimated performance impact."
```